**What's the grey ⏸ in the footer, and will I be told before my login lapses?**

*Just started with Claude Code. There's a little grey pause symbol at the bottom that I don't understand. Separately, I leave background sessions running and worry about getting signed out midway.*

The grey ⏸ badge means you're in manual permission mode. It was added to the footer in Claude Code 2.1.203 (July 7, 2026) so that the active mode is always visible. That version also dealt with your second worry by adding a warning that appears when your login is about to expire. When you see it, re-authenticate, and you can get ahead of the expiry before your background sessions are interrupted.